`created_by_actor_id`, `updated_by_actor_id` and `archived_by_actor_id` are fields of the Claude API's `ServiceAccount` object, which represents a named non-human workload identity. In that order, they identify the actor that created the service account, the actor that last updated it, and the actor that archived it. Each field is a string or null, and a string value is a tagged ID with the prefix `user_` or `svac_`.